Being able to create IAM roles in the AWS account, or holding wide S3 and KMS rights there, is enough to read an Enterprise Frontier Safeguards (EFS) bucket's transcripts, review files and file metadata, delete files and cut off Anthropic's access. Consider this before letting others into the account. The bucket's encryption key is administered by the account root through `kms:*`, and the S3 service may use `kms:GenerateDataKey` on it for inventory reports, restricted to that account and bucket. This rotating `SYMMETRIC_DEFAULT`, `ENCRYPT_DECRYPT` key is `RetentionKey` in the CloudFormation template.